A developer at a bookshop shows Claude's recommendations to customers as they are generated, and glues the pieces into one string by hand so that she can save each reply. Her app calls Claude on Vertex AI with the Python SDK's streaming interface, which can hand over the assembled result itself. After streaming completes, `stream.get_final_message()` returns the complete message object:

```python
with client.messages.stream(
    model=model,
    max_tokens=1000,
    messages=messages
) as stream:
    for text in stream.text_stream:
        pass  # Send to client in real application

    final_message = stream.get_final_message()
```

The call sits inside the `with` block, after the loop over `stream.text_stream`, which yields the text chunks. Customers still see the reply build up in real time, and `final_message` is ready for database storage, conversation history or further processing.